**Q: What is "Mastering Async Agents: Production Insights from Cognition Labs"? Is it a paper or a talk?**

It is an on-demand webinar from Cognition and Anthropic, listed among the webinars on claude.com. Its page describes it as a technical deep dive into async agents, meaning agents that work independently on complex tasks. The page says the session goes beyond theory and shows real implementations, architectural decisions and practical learnings from building production async agent systems. Cognition is the company that makes Devin, the AI Software Engineer. The featured speakers are Jeremy Hadfield of Applied AI at Anthropic and Walden Yan, co-founder at Cognition.